**Will Claude Desktop respect the SSH setup I already have?**

*I've got years of tweaks in my SSH config, keys loaded in an agent, and a bastion box I hop through. If I start a remote session from Claude Desktop, do I have to redo all that inside the app?*

Usually not. For an SSH session, which runs Claude Code on a remote machine while you work in Claude Desktop, the app launches the `ssh` program that is already on your computer. Your SSH config, your keys, your SSH agent and your jump host (the bastion) therefore all apply to the connection.

The exception is Windows in some cases: with a Claude account sign-in, Desktop can use a built-in SSH client there instead of `ssh`.